**Q: I assume the review-contract skill in Anthropic's legal plugin asks me about the deal before it starts picking through clauses. Is that the order?**

Yes. The workflow of the review-contract skill, in the Legal Productivity Plugin of the anthropics/knowledge-work-plugins repository, begins with four steps in a fixed order. Step 1 is accepting the contract, as a file, a URL or pasted text. Step 2 is gathering context from you, such as which side you are on and your deadline. Step 3 is loading your organization's playbook, which records its negotiation positions. Step 4 is the clause-by-clause analysis. The questions about the deal therefore come second, ahead of both the playbook and the clause review.